A ticket lands with the infrastructure group at a moving company: "Please get Idira ready so our quote estimator can reach Claude." The engineer who picks it up wants a definite list of what to prepare on the Idira side.

The estimator will use Workload Identity Federation (WIF), which swaps a token from Idira Secure Workload Access (SWA) for an Anthropic access token. That token is a JWT-SVID, a short-lived JWT holding the workload's SPIFFE ID. SWA needs three things in place first:

- A trust domain with a node group that assigns the estimator a SPIFFE ID.
- The SWA Agent running on the estimator's host.
- The trust domain's `jwt.token_ttl` at `3600` seconds or lower.

The lifetime setting matters because Anthropic, by default, rejects JWT-SVIDs that last longer than 3600 seconds. A trust domain configured for 5400 seconds would have to be shortened.